**Q: Curious what the last stretch of Claude Academy's Amazon Bedrock course looks like. Is there anything on Claude Code or on agents in general?**

Both appear in "Agents", the last module before the final assessment in the Claude Academy course "Claude with Amazon Bedrock". It has seven lessons:

- Claude Code in action
- Enhancements with MCP servers (MCP stands for Model Context Protocol)
- Parallelizing Claude Code
- Automated debugging
- Computer Use
- How Computer Use works
- Qualities of agents

Two lesson titles name Claude Code directly, two deal with Computer Use, and the closing lesson looks at the qualities of agents. The final assessment quiz follows this module.